The Claude Enterprise Analytics API provides programmatic access to usage and cost data. It returns ranked lists of users by tokens used or dollars spent, as well as usage and cost trends over time broken down by product, model, RBAC (role-based access control) group, context window, region, or service tier (standard vs. fast). Each request is capped at a window 31 days wide, which must start within the last 365 days and no earlier than January 1, 2026.